**Shape of a `user.message` event in Bedrock thread events**

A `user.message` event appears in the example 200 response of List Session Thread Events, the beta Claude Managed Agents endpoint on Amazon Bedrock. It has five fields: an `id` that begins with `sevt_`, a `content` array of blocks, a `sent_by` object, a `type`, and a `processed_at` timestamp.

```json
{
  "id": "sevt_011CZkZGPp1iBcp4kaQSihUm",
  "content": [
    {
      "text": "Summarize claim 2291.",
      "type": "text"
    }
  ],
  "sent_by": {
    "arn": "arn:aws:iam::111122223333:role/ExampleRole",
    "role_id": "AROAEXAMPLEID",
    "type": "role_actor"
  },
  "type": "user.message",
  "processed_at": "2026-03-15T10:00:00Z"
}
```